The access token and the refresh token in Claude Platform Linked billing (beta) have very different lifetimes. A customer's access token lasts at most 1 hour, and you should exchange the refresh token for a new pair before that time runs out. A refresh token lasts at most 1 year, counted from the code exchange that took place at linking. Refreshing doesn't move that deadline, so link the customer again before it arrives.